After a year of calling Claude directly, the Java backend of a furniture store's product-description generator is moving to reach Claude through a cloud platform. The developer plans to swap the existing Anthropic dependency for a cloud-specific one and take whichever version is newest.

That plan needs two corrections. In the Anthropic Java SDK, cloud platform integrations and the client-side MCP helpers ship as add-ons, meaning separate artifacts outside the core library. An add-on is installed alongside `anthropic-java`, never in its place, since the core artifact provides `AnthropicOkHttpClient`. The two must also use the same version.

This Gradle pair shows the pattern with the MCP helpers add-on:

```kotlin
implementation("com.anthropic:anthropic-java:3.27.0")
implementation("com.anthropic:anthropic-java-mcp:3.27.0")
```

For a cloud platform, the developer keeps the first line and replaces `anthropic-java-mcp` in the second with that platform's artifact name.